CRED, the Indian fintech platform, ran an evaluation process and selected Anthropic's Claude models over alternatives. The team gave its reason directly in Anthropic's customer story: "We chose Anthropic's Claude models for their performance in programming-related tasks." CRED wanted the models for its software development lifecycle, and its adoption later grew with Claude Sonnet 3.7 and Claude Sonnet 4.0.